**Q: If my database throws an error while the Agent SDK is saving a transcript, does it try again?**

Yes, within limits. The Claude Agent SDK mirrors session transcripts to your own backend through a `SessionStore` adapter, and it calls the adapter's `append()` method with batches of transcript entries. These mirror writes are best-effort. When `append()` rejects, the SDK waits a short backoff and resends the batch, up to two more times, so one batch gets three attempts at most.

Timeouts are the exception. An `append()` call that times out is not sent again, because the original call may still complete and land in your store. A rejection therefore triggers retries, while a timeout does not.